**Three objections to figurative phrasing**

Figurative phrasing shows off the writer rather than carrying the idea. It forces extra effort on the reader. It also loses precision, since a metaphor brings connotations that the writer never selected. Anthropic's long anti-density prompt for Claude Fable 5.1 makes these three arguments, contrasts "a dial worth turning" with the literal "a parameter worth varying," and ends by telling the model to pick a literal phrase whenever one exists. The prompt calls the pattern "mannered prose" and defines it as metaphor and flourish standing in for direct statement.